**Q: Adding "Photo-realistic Instagram/TikTok creator clip aesthetic" to my avatar prompt is just a harmless style hint, isn't it?**

The QuickDesign skill's avatar reference says otherwise. It reports that this phrase alone causes `nano-banana-2` to regenerate the image, because the model re-renders the picture to match its own idea of a "TikTok aesthetic". For that reason the phrase sits in the skill's list of compose-style triggers, the wordings that produce a fresh render rather than an in-place change to the creator's photo. Those triggers are to be avoided for UGC (user-generated content) ads unless the setting changes. To keep the casual look, the skill ties it to the uploaded photo, labeled `@Image1`, with wording such as "Lo-fi creator-selfie aesthetic — same as @Image1".